Valid files, a valid key, and still a `400`: a landscaping company's developer cannot get an update of the garden-quote plugin accepted. With `POST /v1/organizations/plugins/{plugin_id}/versions` in the Claude Enterprise Plugins API, two causes of `400` have nothing to do with broken files.

The first is where the plugin lives. A plugin in a marketplace synchronized from Git does not take uploads through this endpoint, and the update has to be made in the repository.

The second is the name. The `name` in the uploaded manifest must equal the plugin's `name`. If the plugin is called `garden-quotes` and the new manifest says `garden-quotes-v2`, the upload is rejected, and the fix is to set the manifest `name` back to `garden-quotes`.

An upload that breaks the upload requirements also returns `400`.